**Q: I've run several trials, and now I'm drafting with the NIH/FDA template in Anthropic's clinical-trial-protocol skill. What does it say should determine how intensively we monitor?**

According to the template (anthropics/healthcare GitHub repository, Section 10.1.7), the type, frequency, and extent of monitoring depend on a range of factors considered during the risk assessment. These include:

- complexity of the study design
- types of study endpoints
- clinical complexity of the study population
- geography
- relative experience of the Principal Investigator (PI), and of the sponsor with the PI
- electronic data capture
- relative safety of the study intervention
- stage of the study
- quantity of data